**Q: My sandbox already contains a folder of reference data. When I create a Claude Managed Agents session on Amazon Bedrock, how do I tell the agent about it without mounting anything from S3?**

Add a `sandbox_path` entry to `resources` in the beta create-session call, `POST /anthropic/v1/sessions`. This resource type points the agent at a folder or file that the session's sandbox already holds:

```json
"resources": [
  { "type": "sandbox_path", "path": "/opt/reference-data" }
]
```

Nothing is mounted for this entry. The path is also not checked to exist, so a typo or a missing folder is not caught by an existence check, and you should confirm the path yourself. One requirement applies to the agent: it must have the `read` tool enabled.